**Code review: a Python configuration file for Claude Opus 4.8**

A pull request adds these application constants for model routing and cost tracking:

```python
OPUS_4_8_IDS = {
    "claude_api": "claude-opus-4-8",
    "bedrock": "claude-opus-4-8",
    "bedrock_runtime": "claude-opus-4-8",
}
OPUS_4_8_USD_PER_MTOK = {"input": 5, "output": 25, "cache_write": 6.25}
CACHE_READ_RATIO = 0.10  # all models
```

**Comment 1.** The Claude API entry is right, but both Bedrock entries are wrong. Amazon Bedrock needs `anthropic.claude-opus-4-8`, and the bedrock-runtime option needs `global.anthropic.claude-opus-4-8`.

**Comment 2.** The $5 input and $25 output prices per million tokens match Claude Opus 4.8. A single `cache_write` key loses information, though. The $6.25 rate is for a 5-minute cache write, while a 1-hour write costs $10. Reads cost $0.50. If batch jobs are tracked here too, note that the Batch API halves both input and output prices.

**Comment 3.** No one cache read ratio holds for every model. Ten percent of base input price is correct for Claude Opus 4.8. The share drops to 5% on Claude Sonnet 5.5, Claude Sonnet 5.6, Claude Opus 5.5 and Claude Opus 5.6, and to 2.5% on Claude Fable 5.1, Claude Fable 5.2, Claude Mythos 5.1 and Claude Mythos 5.2. Store read prices per model.

Suggested revision:

```python
OPUS_4_8_IDS = {
    "claude_api": "claude-opus-4-8",
    "bedrock": "anthropic.claude-opus-4-8",
    "bedrock_runtime": "global.anthropic.claude-opus-4-8",
}
OPUS_4_8_USD_PER_MTOK = {
    "input": 5,
    "output": 25,
    "cache_write_5m": 6.25,
    "cache_write_1h": 10,
    "cache_read": 0.50,
}
```